**Q: What exactly gets written in Canopy's "Shared Contract" phase, and how is it checked?**

Phase 1 of the Canopy build plan, in Anthropic's archived anthropics/riv2025-long-horizon-coding-agent-demo repository, is marked "DO FIRST — no other code before this." The agent writes Zod validation schemas in shared/src/schemas/ for common, project, issue, sprint, board, comment and search, with an index.ts in that folder re-exporting them. TypeScript types go in shared/src/types.ts and are derived from the schemas with `z.infer<>`. The route map goes in shared/src/endpoints.ts, and shared/src/index.ts re-exports schemas, types and endpoints.

The phase is verified when this type check passes:

```bash
cd shared && npx tsc --noEmit
```

The work is then committed with the message "feat: add shared API contract with Zod schemas".